**Which Shopify fields end up where in a post made with Anthropic's social-content-engine skill?**

The skill's Shopify reference, part of the small-business plugin, has Claude read products and their variants, then assigns each field a job:

| Shopify field | Where it goes |
|---|---|
| `title` | Headline slot and caption subject |
| `images[].src` | Image slots in the design |
| `variants[].price` | The price, in the caption or a dedicated price slot |
| `tags`, `product_type` | Grouping products around a theme |

A product's name therefore drives both the headline and what the caption is about, while tags and product type help Claude decide which products belong together in a themed post.